**Replacing tool output from a hook**

A hook that runs after a tool call can substitute different output, whichever tool was called. In the Claude Agent SDK for TypeScript this became possible for all tools with release 0.2.121. Code that still sets `updatedMCPToolOutput` relies on a field which that release marked as deprecated. The field that covers every tool sits on `PostToolUseHookSpecificOutput` and is called `updatedToolOutput`.